An old code sample from a colleague is the starting point for a developer at a wholesale flower distributor who must build a new token and cost report. The sample calls `cost_report` under `/v1/organizations/analytics/`, and the distributor is on Claude Enterprise.

For new work, the Usage and Cost Analytics API is the one to use. It reports token usage and cost, and it serves both Claude Console and Claude Enterprise organizations. The sample's endpoint belongs to a group of four in the Claude Enterprise Analytics API that are legacy: `usage_report`, `cost_report`, `user_usage_report`, and `user_cost_report`. All four remain supported, so the colleague's existing job can keep calling them. The legacy label stops there. The other Claude Enterprise Analytics API endpoints, which cover engagement and adoption data such as active-user summaries, are not legacy.